**Trying to reproduce Anthropic's caching factor for Claude Haiku 5.5 on Claude Managed Agents. What's in the numerator and the denominator?**

Both are prices for the same recorded requests, since Claude Managed Agents applies prompt caching itself. The numerator is the October 7, 2026 run's token cost with every input token at the input price and output tokens unchanged. The denominator prices each session alone, with each request's prior prompt as a cache read and its new tokens as a 5-minute cache write. Every request is priced for its own prompt length in both, so prompts over 100,000 tokens pay the higher prices on each side. The ratio across the 79 tasks is 1.7, and a second run on October 8, 2026, also gave 1.7.